**DataCamp plugin: team and membership tools**

The DataCamp plugin for Claude lists tools for teams and membership on its marketplace page, among them:

```
create_team
delete_team
add_team_member
get_group
create_invite_link
approve_waitlist_entry
deny_waitlist_entry
```

The names refer to creating and deleting teams, adding a member to a team, fetching a group, creating an invite link, and approving or denying an entry on a waitlist. The listing states that the plugin's team admin features are unlocked by authenticating.